Delegation instructions are not client authorization in Claude Managed Agents (beta). If a coordinator agent writes "go ahead and rewrite these files" to a subagent in a multiagent session, that sentence comes from the coordinator and sits in a thread where the client never posts, so it is not regarded as the client's intent. The server may nonetheless read the sentence and be swayed by it, possibly toward permitting the call. This is how the `auto` tool permission, under which the server evaluates tool calls, handles everything in a subagent's thread.